**Two of us are arguing. He says Bedrock has four models with preserved thinking, I say nine. Who's wrong?**

Neither of you, because there are two Bedrock offerings. Your number fits Amazon Bedrock (bedrock-runtime), which lists preserved thinking in the Messages API for Claude Fable 5.2 and 5.1, Claude Mythos 5.2 and 5.1, Claude Opus 5.6 and 5.5, Claude Sonnet 5.6 and 5.5, and Claude Haiku 5.5.

His number fits Amazon Bedrock, where the list is Claude Fable 5.1, Claude Opus 5.5, Claude Sonnet 5.5, and Claude Haiku 5.5.

Preserved thinking determines whether the model can use thinking blocks sent back from earlier turns. Both Bedrock offerings list it for the Messages API only, and neither lists it for Managed Agents.